A freelance illustrator building her portfolio site knows roughly how she wants it to look but struggles to put that into words. She would rather adjust controls, see the result and get a written description of what she chose.

Playground, a plugin listed in the Claude marketplace at claude.com/marketplace/plugins/playground, generates this kind of tool. It creates interactive HTML playgrounds, which are self-contained single-file explorers. Each has three parts: visual controls, a live preview panel, and a natural-language prompt output with a one-click copy button.

She invokes the plugin's skill with `/playground` followed by what she wants to explore. In the generated page, she adjusts the controls and watches the preview. When it looks right, the copy button takes the prompt text in one click.